Choosing between the two streaming methods in the Anthropic Python SDK depends on what the application needs from the response. If it wants accumulated text or a complete message at the end, the fit is `client.messages.stream(...)`, whose stream object offers `text_stream` and `get_final_message()`. If handling individual events is enough, memory use drops with the option that skips assembling a final message and returns just the event iterable: `client.messages.create(..., stream=True)`.